**Q: I write a lot of memos in Google Docs. If I ask Claude to clean one up, it just overwrites my text, right?**

No. Claude for Google Docs, one part of the Claude for Google Workspace add-on (in beta), puts its changes in front of you as a suggestion. You review that suggestion and either apply it or dismiss it. For a memo that already exists, it can tighten the wording and the structure. When you have nothing written yet, it can draft from scratch. The decision about whether a proposed edit goes into your memo stays with you.